For a Claude Tag Bundle's domain entries (rules that allow or block hosts) to apply in a channel or workspace, attach the Bundle there. Calls to the beta Claude Tag API, which only Claude Enterprise organizations can use, identify the Bundle by an ID starting with `capp_`. On top of the API's general prerequisites, set `ANTHROPIC_API_KEY` to an Enterprise Admin API key. Changing entries takes the `write:claude_tag` scope on that key, and reading them takes `read:claude_tag`.